During a review of an AWS policy for a marina-management app, a colleague circles two actions granted on resource `*` and asks what they are for. The app's berth-booking agents run on a self-hosted Claude Managed Agents server that calls Amazon Bedrock.

The actions are `bedrock:ListFoundationModels` and `bedrock:ListInferenceProfiles`. The server uses them to read Amazon Bedrock's model lists, which is what lets an agent use a model that is newer than the server's own release. A team that wants that ability keeps both actions on `*`.

A team that doesn't want the server reading those lists can turn the behavior off in the settings file:

```yaml
inference:
  provider: bedrock
  region: us-east-1
  list_models: false
```

The permissions for invoking models, `bedrock:InvokeModel` and `bedrock:InvokeModelWithResponseStream`, are still required.